Reading one project in detail and removing one project for compliance purposes both use the same route in the Claude Compliance API, and only the HTTP method differs. Deletion is done with the DELETE method. Detailed information is fetched with the GET method and arrives in an object named `ProjectRetrieveResponse`. In each case the project's identifier fills the `{project_id}` placeholder:

```
DELETE /v1/compliance/apps/projects/{project_id}
GET /v1/compliance/apps/projects/{project_id}
```